`k12-lesson-differentiation/rubrics/` is the folder in the `evals` directory of anthropics/k12-teacher-skills for scoring differentiation outputs, such as those of the `k12-lesson-differentiation` skill, which adapts an existing lesson into tiered versions. The folder contains two rubrics. `differentiation.csv` lists the tiered differentiation criteria, and `clarifying_question.csv` is a scorer for the model's clarification behavior.